**Q: I called `GET /databases/{id}` on the Notion API with version 2025-09-03 and I can't find the column definitions anywhere in the response. Where did the schema go?**

It lives on the data source. In that version, as the notion-api skill in Anthropic's claude-tag-plugins repository explains, a database is a container, and each of its data sources owns a schema and rows. `GET /databases/{id}` returns only the container: `title`, `description`, `parent`, `is_inline` and `data_sources: [{id, name}]`.

Take the data source ID from `data_sources[].id`, then call `GET /data_sources/{id}`. That response carries `title`, `description`, `properties{}`, `parent` (which is the database) and `database_parent`.